`ANTHROPIC_API_KEY`, once set in the environment, is what the Claude SDK and the `ant` CLI authenticate with in place of two keyless methods. They don't look for a CLI sign-in (the access token stored by `ant auth login`) or for Workload Identity Federation (short-lived tokens for code in CI, on a server, or in a cluster). One exception ranks higher still: a credential that your code passes to the SDK comes before the variable.